# Worked Example: Answering a Risk Question with RAG and Claude

**Situation.** An analyst has an 800-page private financial report and an application built with the Claude API. Because the report is private, Claude knows nothing about its contents. Whatever Claude needs in order to answer must be supplied in the prompt, and the amount of text that a prompt accepts is limited. The application uses Retrieval Augmented Generation (RAG), which sends Claude selected pieces of a document instead of all of it.

**Stage 1: preprocessing.** Before any question arrives, the application breaks the report into smaller chunks of text. In this example the chunks correspond to parts of the report, including Strategy Outlook, Balance Sheet, Market Data, Auditor's Report and Risk Factors.

**Stage 2: answering.**

1. The analyst asks, "What risks does this company face?"
2. The application searches through its chunks for the ones most relevant to the question.
3. The search finds the "Risk Factors" section.
4. The application builds a prompt containing the analyst's question and just that chunk, then sends it to Claude. Chunks such as Balance Sheet and Market Data are left out.

**What had to be built.** Two pieces of implementation work made this flow possible. One is the preprocessing step that chunked the report in stage 1. The other is the search mechanism used in stage 2, which has to decide which chunks count as "relevant" to a given question. An application that simply includes the whole document in its prompt requires neither piece.